**Why would `low` effort cost less than no thinking at all?**

*Someone told me that a little thinking uses fewer tokens than none in a desktop agent. That sounds backwards. True?*

It holds for a specific setup: the `computer_20251124` computer use tool (beta header required) on Claude Sonnet 4.6 or Claude Opus 4.6. According to Anthropic's internal benchmarking, an `effort` of `low` on these models uses fewer output tokens than disabling thinking entirely.

Retries explain it. At `low`, Claude Sonnet 4.6 and Claude Opus 4.6 make fewer mistakes than with thinking off, and fewer mistakes mean fewer repeated attempts in the agent loop. That makes `low` a strong option for cost-sensitive loops on the Claude API. For general use on these two models, `medium` remains the suggested default because of its accuracy-to-cost ratio.